**Q: I went looking for Zoom Auto Dialer scopes in the Claude Zoom plugin and only spotted one. Is there really just one listed?**

Yes, there is just one. The granular OAuth scopes reference in the Zoom plugin (`partner-built/zoom-plugin` in Anthropic's `knowledge-work-plugins` repository) has a Zoom Auto Dialer heading with a single group, Prospect Management, and that group's table has one row with one scope:

```
zoom_auto_dialer:update:prospects:admin
```

It is an `update` scope on `prospects` with the `:admin` suffix, and the file shows no unsuffixed or `:master` variant beside it. The endpoint column for that row reads "Next OAuth error messages," so the row's label does not describe a prospect operation.